Kenji hard-coded his model's context size into a progress bar for a long-running refactoring agent. His bar reads lower than the percentage the agent itself reports, and he can't see why the two disagree.

The denominator may differ. In the TypeScript Agent SDK's `getContextUsage()` response, `totalTokens` is the session's current context usage and `maxTokens` is the window that usage is measured against. That window is the model's context window, or the lower auto-compaction window when one applies. `percentage` is `totalTokens` as a rounded percentage of that window. `rawMaxTokens` carries the same value as `maxTokens`, so switching to it changes nothing. Kenji can drop his constant and use the reported fields.

```typescript
// q is the Query object that query() returned
const u = await q.getContextUsage();
console.log(`${u.totalTokens} / ${u.maxTokens} (${u.percentage}%)`);
```